Turning off the telemetry switches on the **Telemetry & updates** page of the Enterprise Admin Console leaves some records at Anthropic unchanged. Analytics of the console and Claude sign-in, such as the pages a person views and the actions they take, are still kept. So are entries about the console, Claude sign-in, and requests from users' Claude Desktop apps, which can hold the API route and result, time, user agent, IP address, and organization and account IDs. Those entries are Anthropic's service logs.